**Got the claude-for-legal folder unzipped on my desktop. How do I point Claude Code at it?**

You add it as a plugin marketplace, which is the step before installing any Claude for Legal plugin. In Claude Code, type `/plugin marketplace add ` with a space at the end. Then drag the unzipped `claude-for-legal` folder onto the terminal window, which fills in the path for you, and press Enter.

Typing the folder's full path works too, for example:

```
/plugin marketplace add /Users/you/Desktop/claude-for-legal
```

Replace that path with the actual location of your unzipped folder.